If a Claude Code session on Sonnet 5 or a Fable model compacts at 200K tokens although the model has a native 1M window and you set no auto-compact window, check your environment variables. Native 1M models use the 200K boundary as their default compaction point once 1M context is turned off, and the setting that does this is `CLAUDE_CODE_DISABLE_1M_CONTEXT=1`.